A minor release of Anthropic's Rust SDK can alter some items that your code depends on, specifically those located in `beta` modules. That allowance is the stated exception to the versioning scheme of the `anthropic` crate, which is SemVer in the form that Cargo defines. Separately, the crate is still pre-release software in public beta, a stage in which breaking changes can oblige you to update code that calls the Claude API.